**The break is logged on a Claude Fable 5.1 request whose code path nobody has touched. Which request should I really blame?**

Look back for a downgrade earlier in that conversation. With preserved thinking, an edit made when the conversation drops to an older model is reported late, only on the next turn that Claude Fable 5.1 handles. The request in your log may simply be where the report landed.

Three kinds of edit behave this way: a system prompt re-rendered at the switch, a tool list re-rendered at the switch, and thinking blocks stripped at the switch. Compare what was sent just before the downgrade with what was sent from then on. A quiet response on the downgraded turn doesn't show that the history was left intact.